**I know `ant apply .` is too broad. Is pointing it at a folder, like `ant apply agents/`, fine for Claude Managed Agents?**

A directory has the same problem as `.`. The `ant` CLI walks whatever directory it is given and creates everything in it that looks like a resource, along with the files you meant to apply. A repo that contains a Claude Code plugin is the typical trap: the plugin's `agents/*.md` and `skills/*/SKILL.md` files look like resources, so files you never read get created as well.

Name each file that you wrote, and preview the plan first:

```sh
ant apply --dry-run -v agents/<name>.md environments/<name>.yaml
ant apply agents/<name>.md environments/<name>.yaml
```